**Design note: different Claude Desktop settings for different populations**

*Requirement.* An engineering pilot group needs a permissive Claude Desktop configuration, while the broader rollout needs a restricted one. The same design fits per-region profiles that point at different inference endpoints.

*Authoring.* The in-app configuration window stores several named configurations. The picker in its top-right corner creates, duplicates, and switches between them. **Apply Changes** and **Export** always act on the selected configuration, so confirm the picker before clicking either. In the mobile device management (MDM) tool, scope each exported profile to its device or user group.

*macOS.* A machine profile is one that the MDM installs for the whole computer. Every Mac gets exactly one, containing every key. Variation therefore comes from scoping machine profiles to device groups: pilot Macs receive the permissive profile and the rest receive the restricted one.

*Windows.* When machine policy (`HKLM`) is present, the app disregards user policy (`HKCU`). Per-user-group variation needs all profiles delivered as user policy, with this key kept empty:

```
HKLM\SOFTWARE\Policies\Claude
```

Any exported `.reg` file sent through user policy needs a path that starts with `HKEY_CURRENT_USER`; correct it if it starts with `HKEY_LOCAL_MACHINE`.

*Alternative for both platforms.* A bootstrap server, which delivers configuration to the app, can serve per-user configuration on macOS and on Windows. In that design the MDM profile holds only the bootstrap keys and not the full configuration. The export and deployment steps for that smaller profile are unchanged.